Organization type decides which role values a Terraform filter on Anthropic organization Users can contain. A Claude Enterprise organization takes `owner`, `primary_owner`, `membership_admin`, `managed` or `user`. For a Console or API organization, the choices are `admin`, `billing`, `claude_code_user`, `developer` and `user`. Only `user` is on both lists. These values go in `find_one_by.roles` on the Anthropic Terraform provider's `anthropic_organization_user` data source, shown here for Claude Enterprise.

```hcl
find_one_by = {
  roles = ["membership_admin", "managed"]
}
```